A platform administrator named Olu wants to inspect what his company's Claude agent does before each tool runs, including routine reads and edits that were approved in advance. A colleague suggested removing all the pre-approvals so that everything passes through the team's approval function, but that would undo a setup that works.

In the Python Agent SDK, the right tool is a `PreToolUse` hook. The approval function, the `can_use_tool` callback, stands in for the interactive permission prompt and is called only when a prompt is due. It is skipped for calls already approved by an `allowed_tools` entry, a settings allow rule, or the permission mode, for example a file edit in `acceptEdits` mode. A `PreToolUse` hook runs for those calls as well, so Olu can keep the pre-approvals and put his check in the hook. Both `query()` and `ClaudeSDKClient` support hooks.